**What changes on each side when you connect an identity provider**

Both your identity provider and your self-hosted Claude Managed Agents server need to know about each other before single sign-on works. The provider comes first: it needs the server registered as an API, under an identifier like `api://cma-server`, and clients must ask for tokens for that API. The server comes second: its settings file needs an entry that describes the provider, followed by a restart of your servers. That entry belongs under `auth.issuers`.